**Before letting support staff read transcripts**

An event-ticketing company wants its support team to read agent sessions when refunds go wrong. One of its MCP servers returns a partner service's raw response as a tool result, and that response includes an access token. The developer assumes that the platform scrubs such values.

Self-hosted Claude Managed Agents doesn't always remove an access token that an MCP server writes into an answer. A token left there joins the session history. From there it reaches the inference provider that answers model calls, the workers that run the agent's tools, your database, its backups, and anyone who can read the session. That last group would now include support.

He changes the MCP server to leave tokens out of its answers. Deleting affected sessions through the API removes their history from the database, but the delete doesn't reach copies such as database backups.